Dana runs IT for a small architecture firm. She adds this month's hires to Zoom by script, and one request is refused. The person is a returning contractor, and Dana submitted the same address he used last year.

The response is a 409 Conflict. According to the Zoom plugin's "User and Meeting Creation Chain" guide, this error during user creation means that the user's email already exists. The guide gives two fixes: use the existing user, or use a different email.

For Dana, the first fix means skipping `POST /users` for the contractor and scheduling his meeting with `POST /users/{userId}/meetings`. The guide's `createMeetingForUser` function accepts either a user ID or an email as its `userId` argument. The second fix means sending the creation request again with another address.